The location tool in Claude on Android uses the device's location to suggest nearby places and services. When a user asks something like "What restaurants are near me?", Claude requests location access if it is not already granted and then provides relevant suggestions. The user can view those locations on a map and get navigation directions. Members of Team or Enterprise plans can't access the location tool at this time.